**Initial tenant setup and deactivation in Claude for Government**

Initial setup and deactivation are two tenant states in Claude for Government that Anthropic controls. While Anthropic is finishing the initial setup of a tenant, sign-in is disabled for everyone. The same is true if Anthropic has deactivated the tenant. Nobody at the agency can lift either block, because only Anthropic can change it. A tenant administrator who is able to sign in knows that the initial setup is finished.